Before a museum's audio-guide scripts go to the recording booth, an agent checks them for house style. The Go developer responsible approved one revision of that agent with the curators and wants each run tied to exactly that revision.

Claude Managed Agents, in the Go SDK's `client.Beta` namespace, lets a session name an agent version. A bare ID goes in the union's `OfString` field. For a specific version, the typed `OfBetaManagedAgentsAgent` field takes both an ID and a version number:

```go
session, err := client.Beta.Sessions.New(ctx, anthropic.BetaSessionNewParams{
    Agent: anthropic.BetaSessionNewParamsAgentUnion{
        OfBetaManagedAgentsAgent: &anthropic.BetaManagedAgentsAgentParams{
            ID:      agent.ID,
            Version: anthropic.Int(agent.Version),
        },
    },
    EnvironmentID: environment.ID,
})
```

The field name depends on the SDK release. Go SDK 2.16.0 and earlier call it `OfBetaManagedAgentsAgents`, with a final "s", so she checks which release her project uses. The agent must already exist before the session is created.